# Comparing the worker on the Claude API, AWS, and Google Cloud

Three platforms offer self-hosted sandboxes through the Managed Agents API: the Claude API, Claude Platform on AWS, and Claude Models on Google Cloud (Anthropic managed). On the availability side they match. Each lists the feature as beta, each covers all models, and the required beta header is `managed-agents-2026-04-01`. The differences appear in the *worker*, the process on your infrastructure that claims queued Claude Managed Agents sessions and runs their tool calls.

**Claude API.** An environment key generated in the Claude Console is an option only here, since those keys don't work on the two cloud platforms.

**Claude Platform on AWS.** The worker authenticates with AWS IAM (SigV4) or with an API key generated in the AWS Console. Its IAM principal needs the `AnthropicSelfHostedEnvironmentAccess` managed policy, plus `sts:GetWebIdentityToken` and `sts:TagGetWebIdentityToken` granted in a policy of your own.

**Claude Models on Google Cloud (Anthropic managed).** Here the worker is code that you author, rather than one of the prebuilt workers in the `ant` CLI or the Python, TypeScript, and Go SDKs. It calls the Environments Work endpoints directly with Google Cloud credentials, and its identity needs `roles/claude.user` on the project. Give it an ID that no other worker uses, and send that ID in the `Anthropic-Worker-ID` header on every poll for work. Keep its credentials out of reach of tool calls.

For a team estimating effort, Google Cloud is therefore the platform where writing the worker is a required development task.